TypeScript was the implementation language chosen for version 1.0.0 of the email-agent demo in anthropics/claude-agent-sdk-demos, dated 2025-08-01. The release, a script for searching mail over the IMAP protocol, listed its TypeScript implementation among its features and named one class as part of it. That class was called EmailSearcher.